Whether to cancel a contract, renegotiate it or let the renewal run is a lawyer's decision, and the agent only recommends. The same limit covers escalation: a flag on a playbook deviation does not show that the term is unacceptable in context, and an unflagged term may still need a look. Routing simply follows the escalation matrix that the team configured, which is "a router, not a reviewer." These limits are set out in the README for Renewal Watcher, Anthropic's contract-renewal agent template in the anthropics/claude-for-legal repository.